**What's the trade-off if I give up on host lists for a Claude Managed Agents environment?**

The alternative to `limited` networking is the `unrestricted` mode, intended for jobs whose sites can't be listed in advance. Its reach is wider than many people expect: the whole sandbox gets full egress (outbound network access), rather than only `web_search` and `web_fetch`. If you choose it, keep secrets and sensitive files out of that sandbox.

When you do know which sites the job reads, stay on `limited` and put them in `allowed_hosts`. And when you're configuring the environment on someone else's behalf, offer `unrestricted` together with the egress warning and let that person decide, instead of selecting it for them.